Halfway through linking a property-maintenance app to Claude, a contractor discovers that she controls the client's AWS account but can change nothing on the Anthropic side. She wants a complete list of requests to send the client once.

Workload Identity Federation (WIF) lets an AWS workload authenticate to the Claude API with an AWS-signed identity token, and it has prerequisites on both sides. In AWS, the workload must be an EKS pod, ECS task, Lambda function, or EC2 instance with an IAM role attached, and the `aws` CLI or an AWS SDK must be available inside it. In the Claude Console, the person doing the setup needs permission to create service accounts, federation issuers, and federation rules for the Anthropic organization. That Console permission is what the contractor lacks. Familiarity with those three WIF concepts is also expected.